Someone who wants a personal skill from Claude Code to work in Cowork, cloud sessions or scheduled tasks can enable it for their claude.ai account, which means a claude.ai skill upload. A `SKILL.md` that loads fine in Claude Code may be rejected at this point if its frontmatter has Claude Code extensions such as `argument-hint`. The file first needs trimming to `allowed-tools`, `compatibility`, `description`, `license`, `metadata` and `name`, the six fields of the Agent Skills spec.